An existing project on v1 of the Model Context Protocol (MCP) TypeScript SDK stays on v1 unless its user requests a migration. The user still gets a single notice, a sentence or two long, with three points: `@modelcontextprotocol/server` (v2) is the current stable release, only bug and security fixes reach v1, and `npx @modelcontextprotocol/codemod@latest v1-to-v2 .` performs the migration. Claude is given this instruction by the mcp-builder skill in Anthropic's anthropics/skills GitHub repository.